**A broken report caused by blank baseline rows**

If the report for a pairwise Claude app eval breaks, one thing to check is whether the baseline's rows have the primary metric at all. It can seem natural to leave them empty, since the baseline is what everything else is compared with, but the report needs that metric on the reference variant too. Fill those rows with the comparative metric's neutral value. For a win metric, an example entry is `win = 0.5`.